`safeguards-data/` is a folder in an Enterprise Frontier Safeguards (EFS) S3 bucket under which each grant and rule for retained data holds just as it does for the folders at the top of the bucket. Other content has its own locations: `transcripts/` for transcripts, and `review-cases/`, `review-responses/`, `review-summaries/` and `review-notices/` for review files. "Test setup" and later checks write, read and delete one small object under `verify/` or `safeguards-data/verify/`, while the transcripts check writes and deletes one under `transcripts/test-setup/`. Those checks also try the roles, and some tries are supposed to be refused.